**`mcpServer`, `mcp_server` and `source` in the TypeScript Claude Agent SDK**

`mcpServer: {name, source}` was added to the options of the `canUseTool` permission callback in version 0.3.274 of the TypeScript Claude Agent SDK. That release also put `mcp_server` on tool hook inputs and `source` on MCP (Model Context Protocol) server status rows. The three fields were added so that a host can key trust on this check:

```ts
source === "sdk"
```